An IT manager at an architecture firm keeps a hand-made lookup sheet that matches cryptic IDs to employees, so that his monthly Claude token report shows people's names. He would like to retire the sheet.

With the Claude API's beta endpoint Get Token Usage By Dimension (`GET /v1/organizations/analytics/usage`), `group_by[]=actor` breaks usage out per identity. In the example response, a user appears in the row's `group` object like this:

```json
"actor": {
  "deleted": false,
  "email_address": "user@example.com",
  "name": "Jane Doe",
  "type": "user_actor",
  "user_id": "user_01WxYzAbCdEfGhJkMnPqRsTu"
}
```

A user actor has `type` set to `"user_actor"`, a `user_id` of the form `user_...`, a `name`, an `email_address` and the boolean `deleted`. His script should check `type` first, because usage can also be attributed to other kinds of identity: `api_actor`, `federated_actor` and `service_account_actor`. The call needs a `read:analytics` key or an Admin API key.